**Q: Reviewing a colleague's Claude Messages API call with four `cache_control` markers scattered through it. What is each one supposed to be doing, and could we add a fifth?**

In the four-breakpoint prompt caching pattern, each marker closes one cached segment:

1. **Tools cache:** the marker on the last tool definition caches all tool definitions.
2. **Reusable instructions cache:** the marker on the static system instructions covers text that rarely changes between requests.
3. **RAG context cache:** the marker on the knowledge base documents lets them be updated without invalidating the tools or instructions.
4. **Conversation history cache:** the marker on the final user message caches the conversation incrementally as it progresses.

Each marker is written as `"cache_control": {"type": "ephemeral"}`. There is no room for a fifth, since these four take up all the available breakpoints.